Claude Tag, the Claude app for Slack channels, is kept away from protected health information (PHI) at a healthcare organization through three measures: Claude is limited to approved channels, direct messages are turned off, and only PHI-free tools are connected. Anthropic's guidance on this configuration is not legal advice. Before Claude is turned on, the organization should review the setup with its legal and compliance teams.